A Claude Code plugin that constrains a dependency to a range such as `~2.1.0` can be disabled at load time because the user's installed version of that dependency doesn't satisfy the range. Users can receive an out-of-range version when the dependency isn't git-backed, since resolving constraints through tags applies to git-backed sources alone. The affected source types are `npm`, `archive`, and `command`.